The `trial_checklist_condense` prompt in the Clinical Trial Forecast skill fixes how headline results appear on a trial card. For each arm, the result is given either as responder n/N or as mean±SD. The placebo-adjusted difference is included together with its confidence interval (CI). The alternative to these results is the expected readout, which the same field of the card can carry instead.